Eval runs cost money, so a developer comparing Claude models and effort levels benefits from shortening the candidate list first. A candidate has to be strictly cheaper than the incumbent configuration, beyond a registered margin, to be adopted in a cost search. If the listed prices already show that a configuration cannot get there, it can be dropped without being run once. This pre-spend check is paper arithmetic with the rate card.